An airline's ground-operations assistant has grown to about 120 instruction packs for Claude. A developer adding one for de-icing schedules wants several summary lines, one per use case, and has begun copying procedure steps into them.

In Agent Skills on Claude Platform, each Skill has exactly one `description` field, located in the frontmatter of its `SKILL.md` file and limited to 1,024 characters. Claude uses that field to choose the right Skill from potentially 100+ available ones.

The work is therefore divided. The description supplies enough detail for Claude to decide when to select the Skill, and the rest of `SKILL.md` holds the implementation details. The developer merges the use cases into one line and moves the steps into the body:

```yaml
description: Builds aircraft de-icing schedules. Use when the user mentions de-icing, frost delays, or winter turnaround planning.
```